A litigation associate spends much of her day in Claude and wants to put legal questions to a specialised legal system without leaving the conversation. She browses the Claude marketplace for something built for legal work.

The listing that fits is Harvey. Its marketplace page describes it in one line: "Answer legal queries, search vaults, and research". The longer description says it will "Bring Harvey's legal intelligence into Claude." Those three purposes cover what she was after: asking legal questions, searching vaults, and doing research.

The page, at claude.com/marketplace/plugins/harvey, has an "Add to Claude" link that opens in a new tab, which is where she starts if she wants Harvey available in Claude.